**OpenTelemetry audit export in Claude for Google Workspace**

OpenTelemetry audit export is one of the Claude Enterprise controls supported by Claude for Google Workspace, the beta sidebar for Google Docs, Sheets, and Slides. It takes effect when a Claude admin has configured a custom OpenTelemetry collector for Office agents in Organization settings. Sessions from all three apps then send the full audit trail to that collector, including prompts and tool inputs and outputs.